The **In this file** switch in Claude for M365 controls whether Office is asked to open the Claude task pane along with a document. Its setting applies to anyone who opens that file with an add-in that has the same add-in ID, and add-ins with different IDs each keep a value of their own. Every install writes the value and displays the switch, including installs where Office does not support automatic opening. A file that is open read-only is the exception: there the add-in hides the switch and leaves the setting as it was.